**I'm new to Claude Code plugins. How do I pause or remove security-guidance? A coworker said `/plugin` wouldn't let her.**

For a user-scope install, run one of these at the Claude Code prompt. To pause the plugin:

```text
/plugin disable security-guidance@claude-plugins-official
```

To remove it:

```text
/plugin uninstall security-guidance@claude-plugins-official
```

Both commands act on your user scope, the install that loads in every new local session you start on that machine.

Your coworker may have run into the exception. When the security-guidance plugin, which has Claude review its own code changes for vulnerabilities, was enabled through managed settings, `/plugin` refuses both **Disable plugin** and **Uninstall**.